**Counting an agent's trips to the web**

A research agent on Claude Managed Agents may search the web and fetch pages many times during one session, and its developer may want to know how often. The session object already keeps that tally. Web search and web fetch request counts accumulate next to the token counts in the session's `usage` object, under the key `server_tool_use`, so the full path to read is `usage.server_tool_use`.